Reporting an intermediate state of a deferred job must not close the tool call on the Messages API, since any `tool_result` without `status: "running"` ends it. The application therefore sends another block with the same `tool_use_id` and repeats the status:

```json
{ "type": "tool_result", "tool_use_id": "toolu_01", "content": "Job 12 is still running the api tests.", "status": "running" }
```

Sent after the call's first answer, this block delivers news and leaves the call open. Async tools, for custom tools on Claude Opus 4.8 and newer models, call it a progress update.